# Interview exercise: reasoning about Claude deployments on Microsoft Foundry

Foundry serves Claude under two hosting options, Hosted on Azure and Hosted on Anthropic. The candidate receives four requirements and explains how to meet each one.

**Requirement 1: fast mode on Claude Opus 5.5.**
*Strong answer:* Use Azure hosting and target the separate `claude-opus-5-5-fast` deployment. Foundry offers this model's fast mode nowhere else.

**Requirement 2: per-message `effort` on Claude Fable 5.1.**
*Strong answer:* The feature is a beta that sets effort in a system message's `output_config`. For the Fable and Mythos models and for Claude Opus 5.6, it works only on Hosted on Anthropic deployments. Requirements 1 and 2 therefore point to different hosting options.
*Follow-up:* Would Claude Haiku 5.5 avoid the hosting limit? Yes, since Foundry's other supported models do not have it, but Haiku 5.5 needs thinking on: `disabled` returns a 400. Claude Sonnet 5.5 has a matching rule, returning a 400 with `between_tools`.

**Requirement 3: change tools by value mid-conversation on Claude Opus 5.5.**
*Strong answer:* Send beta `inline-tools-2026-09-15`. Foundry is one of four platforms listed for it, along with the Claude API, Claude Platform on AWS and Claude Models on Google Cloud (Anthropic managed). That beta also permits changes by reference.
*Weak answer:* Naming `mid-conversation-tool-changes-2026-07-01`, which covers changes by reference.

**Requirement 4: task budgets, portable to other clouds.**
*Strong answer:* Foundry has them in beta through the header `task-budgets-2026-03-13`. The Claude API, Claude Platform on AWS and Vertex AI offer the same beta. Amazon Bedrock does not support task budgets, so portability stops there.